A developer who wants one complete, working Zoom App to start from, with both the server and the page that runs inside Zoom, can find it in the partner-built Zoom plugin for Claude. The backend is an Express server in `server.js`, and the frontend is `public/index.html`, built on the Zoom Apps SDK. This pair of files makes up the example titled "Quick Start - Hello World Zoom App", which belongs to the plugin's `zoom-apps-sdk` skill in the GitHub repository anthropics/knowledge-work-plugins.